"Confirm Integration Surface" is the first step of the Contact Center iOS preflight runbook in the partner-built Zoom plugin for Claude. It asks the developer to confirm the channel target and the integration mode for iOS, noting that the Zoom Contact Center app path and the web embed path have different lifecycle rules. For mobile SDKs it adds two more items to verify: the native service lifecycle and the order in which listeners are registered.